**Q: We want to get rid of an option in the Anthropic TypeScript SDK. My plan is to make it throw right away and ask for a major version. Is that how it's done?**

Usually not. The CLAUDE.md of anthropic-sdk-typescript says that retiring an option before a breaking release means keeping it working, marking it deprecated the way the language does, and removing it at the next breaking release. The option should fail when passed only if the old behavior can't be honored at all, which is why `unrestrictedPaths` on the environment worker throws. As for the version, a breaking release is rare and a maintainer's call, and a small, technically breaking change doesn't warrant one. Describe the compatibility impact in the PR instead of asking for such a release.